**Which customer-owned storage failures should my provisioning script simply retry later? I'm working with a Google Cloud Storage bucket and the Admin API.**

Retry a 503 that has no `error.details.error_code`. In Enterprise Frontier Safeguards (beta), that response means Anthropic couldn't run its check on your bucket. Two requests can return it: the one that activates the External Storage (Anthropic's record of your bucket) and the one that attaches the bucket to a workspace. Have the script try again in a few minutes, and contact your Anthropic account team if the error continues. A 400 from activate is different, since its messages tell you what to fix first.